An intern building a small meeting-notes helper for a law school clinic gets a terse failure from a Zoom tool call: code `-32603`, message `Call handle error`. Nothing in the message says what went wrong, and she is unsure whether the fault is hers.

It could be hers or the server's. The MCP error reference in the partner-built Zoom plugin for Claude (anthropics/knowledge-work-plugins, `zoom-mcp` skill) attributes this error to a missing required parameter or to a server-side call handling failure.

The recommended fix is to re-check the required arguments against the live schema, meaning the tool's current definition of its inputs on the server, and then retry. She compares her call with that schema, adds any required argument she left out, and sends the call again.